**Q: I'd like to try a different approach in Claude Code but keep my current session untouched as a fallback. Is Summarize in the rewind menu the way to do that?**

No. The Summarize options in the `/rewind` menu don't create a second session. You stay where you are and the context gets compressed, much like a targeted `/compact`.

For a separate line of work that leaves the original session intact, branch instead. Use either of these:

```
/branch
```

```bash
claude --continue --fork-session
```

Reach for Summarize when the goal is compressing context in the current session, and for branching when the goal is experimenting with the original preserved.